# Code review: NextAuth.js v4 with a custom token request for Sign in with Claude

**Change under review:** The pull request adds Sign in with Claude (beta) to an app built on NextAuth.js v4. It swaps the library's token request for a hand-written one and lets the library attach a Claude sign-in to an existing account with the same email address.

**Comment 1, blocking: missing checks.** With its token request replaced, NextAuth.js v4 skips the checks in Steps 2 and 4 of the sign-in flow. Step 2 checks `state` and `iss` on the callback. Step 4 validates the ID token, and the signature check is part of what gets skipped. This branch adds neither, so please write both checks in our own code.

**Comment 2, for future changes.** Moving to a different authentication library would not settle the question. Any library might drop these checks when its token request is overridden. Where it does, the application has to perform them.

**Comment 3, blocking: linking by email.** A library may link accounts by address only when it obeys every account-linking rule of Step 5, and this branch doesn't show that it does. The comparison rules are among them:

1. Lowercase just the letters A to Z in the stored address and in the ID token's `email` claim. A built-in case function might alter other letters.
2. Require the two addresses to be identical in full. Dots stay, and so does anything following a `+`.

Under these rules `Sam@example.com` matches `sam@example.com`, while `sam+news@example.com` does not. A looser match could let a user into somebody else's account. When the addresses differ, leave that account unchanged.